**Working in a Windows network share with Claude Code**

To let Claude Code on Windows use a network share as a working directory, give the share a drive letter first, because the UNC form of the path is refused in v2.1.257 and later. Timing matters as well: a drive letter that you add in the middle of a session does not yet carry remote-read trust. So map the share and then hand the drive to Claude Code at launch with `--add-dir`, for example in PowerShell:

```powershell
net use Z: \\server\share
claude --add-dir Z:\
```